A team that authenticates with an AWS access key ID, secret access key and session token archives a workspace by signing the POST request with SigV4:

```bash
curl https://aws-external-anthropic.$AWS_REGION.api.aws/v1/organizations/workspaces/$WORKSPACE_ID/archive \
    -X POST \
    -H 'anthropic-version: 2026-10-21' \
    --aws-sigv4 "aws:amz:$AWS_REGION:aws-external-anthropic" \
    --user "$AWS_ACCESS_KEY_ID:$AWS_SECRET_ACCESS_KEY" \
    -H "x-amz-security-token: $AWS_SESSION_TOKEN" \
    -H "anthropic-workspace-id: $ANTHROPIC_AWS_WORKSPACE_ID"
```

`$WORKSPACE_ID` in the URL names the workspace being archived, and `$ANTHROPIC_AWS_WORKSPACE_ID` fills the `anthropic-workspace-id` header. This is the Claude Platform on AWS form of the beta Archive Workspace call.